# Troubleshooting: a Claude Code mod hook ignores other mods' controls or panes

**Symptom.** On Claude Code v2.1.323 or later, your mod's hook (an event handler registered with `on`) for `ui.press`, `ui.input`, `ui.select` or `ui.focus` stays silent when the control belongs to another mod. A `ui.render` hook likewise skips other mods' panes and their rows above the prompt.

**Cause.** The hook has no `plugin` field in its matcher, the filter object passed as the second argument to `on`. From v2.1.323, a hook without `plugin` leaves other mods out. Before that version it ran for every mod.

**Fix.** Add `plugin`, set to the mod's name without its marketplace, or to `'*'` for all mods:

```javascript
on('ui.press', { plugin: 'other-mod' }, hook)
on('ui.select', { plugin: '*' }, hook)
```

**If the event name is a wildcard.** `on('*', hook)` and `on('ui.*', hook)` carry no matcher and still run for every mod. Once a wildcard has a matcher, that matcher needs `plugin` as well.

**If `{ plugin: '*' }` never fires.** Check the version. This form requires v2.1.323 or later, and on earlier versions a hook using it didn't run.

**If the mod must cover every mod on both old and new versions.** Use `{ plugin: /./ }` on `ui.press`, `ui.input` and `ui.select`. For `ui.focus` and `ui.render`, register on `'ui.*'` and test the event's name in `next.event`:

```javascript
on('ui.input', { plugin: /./ }, hook)

on('ui.*', async ($, e, next) => {
  if (next.event !== 'ui.focus') return next(e)
  // focus handling goes here
  return next(e)
})
```